Cost per task has to be computed from recorded usage, whether the requests come from a live application or from an eval script. On the Claude API that record is `response.usage`. An eval runner saves it next to every output it collects. For an application with no usage logging, and a team without the usage and cost reports, adding this logging is a free-win diff of its own and becomes the way all subsequent cost changes get measured.